**Q: The tool I use isn't among the connectors marketing-monday names. Am I locked out, or will Claude write code against its API?**

Neither applies. The marketing-monday skill in Anthropic's Small Business plugin describes its named connectors as "the tested paths, not a wall." When an owner wants the weekly growth briefing to use a tool that isn't listed or isn't connected, Claude is told to offer `build-connector`. It checks the connector directory first and otherwise connects through Zapier; it never hand-builds against a raw API. Once the connection exists, your tool joins marketing-monday like any other optional connector. The same approval gates still cover it, such as per-review approval before any public review response is posted.